Over a screen share, a developer guides a teammate through the Google Cloud console to add Claude to a birdwatching log app. The teammate keeps asking what to look for on screen.

There are two landmarks, one for each offering. The option labeled **Anthropic managed** is Claude Models on Google Cloud (Anthropic managed), where Anthropic operates the Claude API. The Claude models listed in Model Garden are Claude Models on Google Cloud (Google managed), where Google operates them as part of its Agent Platform.

The team has chosen the Google managed route, so the teammate heads to Model Garden. The project also needs one service enabled, the Agent Platform API:

```
aiplatform.googleapis.com
```

The Anthropic managed offering has its own account setup steps, which cover the services to enable for it.